**Scope inheritance in Claude Tag**

Scopes are the levels at which Claude Tag, Claude in Slack, is granted access: the organization-wide Slack page, a workspace, and a single channel. They stack downward, so a channel sees the union of everything above it plus its own grants. Narrower scopes only ever add. Detaching a channel's access bundle (a named set of connections, repository grants, domains, plugins, and instructions) removes only that channel's additions, and the bundles on the workspace and the Slack page still apply there.